**We accepted Anthropic's zero data retention terms a while back. That means we can follow the guide for giving our customers Enterprise Frontier Safeguards, correct?**

Not if the zero data retention (ZDR) terms are the only ones you accepted. A company that accepted the ZDR terms but not the Enterprise Frontier Safeguards (EFS) terms follows the User profiles guide instead of the setup for offering EFS to customers, which is in beta.

Also check whose Claude traffic you want covered, because there are two separate routes. Offering EFS to customers is for companies that serve Claude to their own customers. Using EFS for your own team's work is a different setup, which you start by getting EFS for your internal organization.